The `CLAUDE.md` hot cache is the working-memory tier of the memory-management skill in Anthropic's productivity plugin (repository anthropics/knowledge-work-plugins). It holds the top ~30 people the user interacts with most, the ~30 most common acronyms and terms, 5–15 active projects, and the user's preferences. The skill gives it an explicit target for turning shorthand into full meaning: "Goal: Cover 90% of daily decoding needs".